An engineer on a warehouse inventory tool has started writing a helper for his GitHub Actions job: trade GitHub's token for an Anthropic one, remember the result, and watch the clock to renew it. The Anthropic SDK already handles those steps under Workload Identity Federation (WIF), the feature that exchanges a GitHub identity token for a short-lived Anthropic access token.

The condition is that the job sets the federation environment variables: `ANTHROPIC_FEDERATION_RULE_ID`, `ANTHROPIC_ORGANIZATION_ID`, `ANTHROPIC_SERVICE_ACCOUNT_ID`, `ANTHROPIC_IDENTITY_TOKEN_FILE`, and `ANTHROPIC_WORKSPACE_ID` when the rule covers multiple workspaces. He then creates the client without credentials, which in Python is `anthropic.Anthropic()`. That client reads GitHub's JSON Web Token (JWT) from the file named by `ANTHROPIC_IDENTITY_TOKEN_FILE` and exchanges it on the first request. It caches the resulting Anthropic access token and refreshes it automatically before it expires. The workflow remains responsible for writing GitHub's token into the file.